# A conversation about who controls a pinned plugin

Two engineers were auditing an organization-owned plugin in their Claude Enterprise organization. It was pinned, meaning `served_version_pinned` was `true` and members received a chosen version.

"It's pinned," Ines said, "so nothing changes unless our pipeline says so."

Tomas agreed only in part. A version uploaded through the Plugins API or stored by a Git synchronization moves `latest_version_id` forward and goes unserved until someone chooses it, which is what lets them upload, test, and promote. A version that an administrator saves in claude.ai is different.

"Different how?"

"It depends on where the pin was last set. After an API pin, the saved version is stored and needs choosing. After a claude.ai pin, look at the newest version before the save. If that was the served version, or one waiting for its content scan, the save might become served with nobody choosing it, and the flag still reads `true`. If it was another version, such as our unserved upload, the save is stored until chosen."

Ines pointed out that their pin had come from the API, months before November 8, 2026. Tomas said that a pin set through the API before that date should be treated as set in claude.ai, and that the way to replace it is to set the wanted version through the API.

"Can I check which kind we have?"

"No field shows it."

They changed the pipeline to send `POST /v1/organizations/plugins/{plugin_id}` with the wanted version on every run, including runs where that version is already served. Every successful request sets the pin through the API again and cancels any wait.